**Side-by-side comparison: Claude Console and Claude Enterprise organizations**

Similar words mean different things in Claude's two kinds of organization. A Claude Console organization serves developers building with the Claude API, and a Claude Enterprise organization serves people using Claude apps such as claude.ai.

| Topic | Claude Console organization | Claude Enterprise organization |
|---|---|---|
| Contents | Members, service accounts (identities for programs), Developer API keys, and workspaces | Members, chats, projects, and files |
| Organization role | One per member, such as admin or developer | One per member, such as primary owner, organization owner, or user |
| Further roles | A role in each workspace the member can use | Custom roles, connected to members by groups |
| Usage view | Usage page and Cost page in the Claude Console | Analytics dashboard in claude.ai |

Several details do not fit in the table.

Workspaces are containers within the Claude Console organization. The default workspace has files, batches, and limits, and other workspaces have those plus members.

Groups belong to the parent organization, the container that a company with Claude Enterprise normally has above its linked organizations. They are not owned by the Claude Enterprise organization.

The reporting views answer different questions. The Usage page (`platform.claude.com/spending/api-usage`) and the Cost page (`platform.claude.com/spending/cost`) show what a Claude Console organization uses and spends. The Analytics dashboard (`claude.ai/analytics`) shows how people use Claude.

Programmatic management of a Claude Enterprise organization uses an Enterprise Admin API key. Such a key manages the organization through the APIs that its scopes cover, so the scopes are what to check when matching a key to a task.